**Q: Is there a separate set of Admin API endpoints for buckets that our customers hold, and which credential do they take?**

There is no separate set. To set up a customer's own bucket for Enterprise Frontier Safeguards (EFS) on Claude Platform, you make the same calls as in the Admin API steps for customer-owned storage, with settings specific to the customer's bucket, such as `user_profile_id` on `POST /v1/organizations/external_storage`.

For authentication, use the credential meant for those storage requests: the one for authenticating Amazon S3 storage requests, or the one for authenticating Cloud Storage requests if the bucket is on Google Cloud Storage. Don't use the credential that you use for customer onboarding calls.